An outdated git installation can halt a Claude Code plugin eval suite before a single case runs, while a machine lacking git entirely has no such problem. The cutoff is Git 2.31: if `git --version` prints anything lower, the suite won't start. Git itself is therefore optional for `claude plugin eval`, but whenever it is present it has to be version 2.31 or newer.